Hoping to pin the destination, Anneke replaced `origin` with a full URL in the push command of her end-of-session backup script. She assumes that nothing a coding session writes can redirect the push now.

In a lifecycle hook on a Claude Code self-hosted runner (public beta on Team and Enterprise plans), that workaround falls short. On v2.1.280 or later the runner fixes some git settings for the `checkout` and `post-session` hooks, but git still reads every setting that the runner doesn't set. These include credential helpers, `url.*.insteadOf` rewrites and filter drivers, from every configuration file, including ones that sessions can write.

That configuration can change where a push goes, even a push to a URL passed on the command line. A credential helper or filter driver named there runs as a program with the hook's privileges. Mint the push credential so it can do no more than this push.